Kwame keeps an inventory spreadsheet of his team's infrastructure and wants a tab for the encryption key records in the company's Claude API organization. Before filling any rows, he has to decide on the columns.

The Claude API's Get External Key endpoint, `GET /v1/organizations/external_keys/{external_key_id}`, supplies the data. It is a beta organization endpoint that returns one external key config, a CMEK record of type `BetaExternalKey`, by ID. Its example 200 response has nine top-level fields: `id`, `attachment`, `created_at`, `display_name`, `geo`, `provider_config`, `type`, `updated_at` and `user_profile_id`.

In that example, `attachment` and `provider_config` are nested objects and the other seven are strings. The two dates look like `2024-10-30T23:58:27.427722Z`. Kwame gives each string field a column and spreads the nested objects over extra columns. These nine names come from an example response, so he checks them against his own results.